**Q: I've always started a fresh chat once things got long, because I figured Claude hits a wall and stops. Do I still have to?**

Usually not, provided you're on a paid Claude plan (Pro, Max, Ultra, Team or Enterprise) with code execution enabled. Under those conditions Claude uses automatic context management: as a conversation approaches the context window limit, Claude summarizes earlier messages to make room for new content. In most cases this lets the conversation continue indefinitely.

There are caveats. Code execution must be enabled, or automatic context management doesn't work. Rare edge cases, such as a very large first message or a system error, can still run into the context window limit. Longer conversations that trigger the feature also use more of your usage limit.